**Seeing and changing effort levels in Claude Code on third-party providers**

Users on Bedrock, Vertex AI, Foundry or a gateway could see what each `/effort` level costs starting with Claude Code 2.1.359, dated January 5, 2027. Those behind a gateway also gained a keyboard way to change effort, as long as the model was Opus 5.5, Sonnet 5.5, Haiku 5.5, Fable 5.1 or a later version of one of them. The shortcut is Shift+Up/Down.